**Sample success response from the action link endpoint**

*Mocking the Claude API's Create Action URL call for tests. What does a 200 look like?*

A successful response from the beta endpoint `POST /v1/user_profiles/{user_profile_id}/action_urls` contains `expires_at`, `type` and `url`:

```json
{
  "expires_at": "2026-03-15T10:15:00Z",
  "type": "user_profile_action_url",
  "url": "https://platform.claude.com/user-profiles/enrollment/M3J0bGJxZ2ppMnptbnB1"
}
```

The `expires_at` field is a timestamp, and the date shown is only an example value. The `type` field is set to `"user_profile_action_url"`. The `url` field holds the link you give to the person who takes the requested action, and it sends the user profile's end customer to the Verification Portal. As a whole, this JSON is a `BetaUserProfileActionURL` object, so your mock can use that name for its type.